At a regional bike-share operator, the lone developer has wired Claude into the tool that drafts rider support replies. The support manager will own the prompt wording from now on. She spends her day in rows and columns, likes learning by trying things, and wants something light.

Anthropic's Google Sheets prompting tutorial fits her. It is a lighter-weight version of the prompt engineering tutorial, delivered as an interactive spreadsheet, and it is one of the tutorials that interactive learners can start with. The developer can send her this link:

```
https://docs.google.com/spreadsheets/d/19jzLgRruG9kjUQNKtCg1ZjdD6l6weA6qRXG5zLIAhC8
```

Anthropic also offers an example-filled version on GitHub, `anthropics/prompt-eng-interactive-tutorial`, which was written for Claude 3 models; "Prompting best practices" takes precedence where those two differ. When the manager begins editing the real support prompt, that page is the living reference for Claude prompting techniques.